# Case study: retiring a tunnel, and the default that changed with it

A platform team ran a deployment-tools MCP server and exposed it to a Claude Managed Agents (beta) agent through the MCP connector. The connector reaches servers from Anthropic's side and needs an HTTP endpoint that Anthropic can get to, directly or through an MCP tunnel. The server had no public address, so the team ran a tunnel.

Later the team adopted a self-hosted sandbox and wanted one less component to operate. They made the sandbox worker the MCP client and declared the server's tools on the agent as custom tools, which are tools that the developer's own code runs. The server no longer needed any inbound connectivity from outside the network, and the tunnel was shut off.

Two findings came out of the review of that change.

The first concerned what Anthropic sees. One engineer assumed the tool traffic now stayed entirely internal. It does not: Anthropic still gets the tool definitions on the agent, each call's input, and the result that the worker posts back.

The second concerned permissions. The MCP toolset defaults to `always_ask`, while custom tools default to `always_allow`. The team's declarations had carried over only names, descriptions, and schemas, so every wrapped tool had the permissive default. They fixed it by adding a `permission_policy` to each tool. The field is spelled `permissionPolicy` in the Java and PHP SDKs and `PermissionPolicy` in C# and Go.